The organization ID issued by Anthropic links a customer-managed encryption key (CMEK) to your organization. Its placement varies with the key management service (KMS): a key policy condition, a label, or a tag, as shown on your setup page. When organizations on Claude Platform or Claude Enterprise share one key, it carries the ID of each. Claude Platform on AWS is the exception, because its key policy names your AWS account instead of the organization ID.